**Q: Does Access Transparency logging depend on the Compliance API toggle? I believed that switching it off paused the whole thing.**

The toggle controls reading, not recording. When Access Transparency is enabled, Anthropic records an `anthropic_access` event each time one of its employees views your covered content, and that recording continues while the Compliance API is off.

What you lose with the Compliance API off is your access to those events, since you can read them only while it's on. After you turn it back on, the Compliance API Activity Feed returns them, including the ones recorded while it was off. Disabling the Compliance API therefore blocks your reads for that period without leaving a gap in the record.